**Q: My Claude Code scheduled task runs in the cloud while I'm asleep. What happens if Claude asks to open a web page and I'm not around to reply?**

It searches for the page instead. Claude Code 2.1.340 improved cloud scheduled tasks for this situation: Claude asks to open the web page, and if nobody answers, it turns to a search for that page rather than opening it. The changelog lists this improvement for cloud scheduled tasks specifically, and the condition is that the request to open the page goes unanswered.